The IT director of a state revenue department works with federal tax information every day, and a colleague at the sheriff's office handles criminal justice records. Both ask which version of Anthropic's AI agencies like theirs normally choose.

Claude Enterprise is not authorized under FedRAMP, a certification for cloud services. Because of that, Anthropic says, agencies with criminal justice information (CJIS), federal tax information (IRS Publication 1075), or similarly restricted data typically take one of three other paths. They use Claude for Government, Anthropic's FedRAMP High offering, or Claude through Amazon Bedrock in AWS GovCloud, or Claude through Google Cloud Vertex AI with Assured Workloads. Anthropic describes this use as happening inside an environment the agency's security team has approved, so each of the two officials would involve their own security team in the choice.